Amara works in customer support at a furniture maker and often uploads product manuals while chatting with Claude through her company login. She has a question about how private those chats and files are, and she does not know where to send it.

Her login is a Claude for Work plan account, which means that it belongs to her employer's Team or Enterprise plan. Anthropic encourages members who have questions about data privacy in a Claude for Work plan account to contact their organization's account owner or owners.

Amara should therefore raise the question inside her own company. The organization's designated Primary Owner manages her Work account and its associated data, and can request data exports that may contain her conversations with Claude, uploaded files and usage patterns.